# What Claude Code Includes and What You Add

Claude Code pairs a model that reasons about your code with built-in tools for file operations, search, execution, and web access. Those tools handle most coding tasks. On top of them sits an extension layer, whose features customize what Claude knows, connect it to external services, and automate workflows. The layer consists of CLAUDE.md, output styles, skills, code intelligence, MCP, subagents, dynamic workflows, cross-session messaging, hooks, and plugins with their marketplaces.

Each extension attaches to a different part of the agentic loop, and they differ in when they act. Three features illustrate the range.

**Always-on context.** CLAUDE.md is persistent context that Claude sees in every conversation. It holds project conventions and "always do X" rules:

```markdown
Use pnpm, not npm. Run tests before committing.
```

A rule earns its place there once Claude has gotten a convention or command wrong twice.

**On-demand capabilities.** A skill is a markdown file of knowledge, workflows, or instructions, and skills are the most flexible extension. You can call one with a command such as `/deploy`, or Claude can load it automatically when it is relevant. It runs either in your current conversation or in an isolated context through a subagent, a worker that runs its own loop and returns a summary.

**Background automation.** A hook fires when Claude Code reaches a lifecycle event. What it runs can be your script, an HTTP request, an MCP tool call, a prompt, or a subagent. Hooks suit automation that has to happen on every matching event without anyone asking, for example running ESLint after each file edit.